**Watching a whole Claude Managed Agents team live**

Seeing a coordinator and its subagents write at the same time takes several connections, because each stream previews the text of only one thread. Keep the session-level stream (`client.beta.sessions.events.stream` in Python) open for the coordinator. Each subagent gets a separate watcher, run in a background thread, that reads `client.beta.sessions.threads.events.stream`. The cue to launch a watcher is the `session.thread_created` event: its `session_thread_id` identifies the stream to open, and its `agent_name` can label the output. This uses the `managed-agents-2026-04-01` beta header and `anthropic>=0.118.0`.